**Declaring a remote MCP server without redirects or unsupported keys**

Claude Desktop on 3P won't follow a redirect from one address to another when a plugin in its `org-plugins/` directory lists a remote MCP server, so the final address is the one to write in `url`. The only other supported settings for that `.mcp.json` entry are `headers` and `oauth`. The server's kind is `http` or `sse`, and the key that carries it is `type`. Writing `transport` there is the mistake to avoid.

```json
"internal-search": { "type": "http", "url": "https://mcp.example.corp", "oauth": true }
```